Rafael, a solo consultant, wants a general helper on AWS that can research, write code and run commands, and he would like a working payload to adapt instead of guessing at field names.

Create Agent (`POST /anthropic/v1/agents`) in the Claude Managed Agents beta on Amazon Bedrock accepts a body like this:

```json
{
  "execution_identity": {
    "role_arn": "arn:aws:iam::111122223333:role/ExampleAgentRole",
    "type": "aws_role"
  },
  "model": "us.anthropic.claude-sonnet-5-5",
  "name": "My First Agent",
  "description": "A general-purpose starter agent.",
  "metadata": {"foo": "bar"},
  "skills": [{"path": "/workspace/skills", "type": "sandbox_path"}],
  "system": "<system prompt>",
  "tools": [{"type": "agent_toolset_20260401"}]
}
```

`execution_identity` is the required IAM role that sessions can take when they name none. `model` is an inference profile ID; a bare name such as `claude-sonnet-5-5` gets a 400 error. The `skills` entry points to a folder of skills in the session's sandbox, and `agent_toolset_20260401` configures the built-in agent tools. `web_fetch` and `web_search` are not supported on Amazon Bedrock.